**A project's tools that don't show up for a new teammate**

On her first day, Ines clones the team repository, which contains a `.mcp.json` file defining the project's MCP servers, the connections that give Claude Code extra tools. Everyone else can ask Claude to query the staging database, but her session has no such tool. She vaguely recalls clicking through a prompt that morning.

The `/mcp` command can tell her what happened. Claude Code 2.1.352 (December 17, 2026) improved it to list a project's `.mcp.json` servers that are pending approval or were rejected, with what to do about each. She runs:

```
/mcp
```

If the database server appears as pending approval or as rejected, she follows the guidance shown for that server.